To use the ext-apps library from an inline `<script type="module">` block in an MCP-app widget, its closing `export{…}` statement gets turned into a global assignment during the build. Each `local as exported` pair becomes `exported:local` inside `globalThis.ExtApps={…}`, and a name with no alias maps to itself:

```ts
const [local, exported] = pair.split(" as ").map((s) => s.trim());
return `${exported ?? local}:${local}`;
```

The file being rewritten is the minified, self-contained browser build (roughly 300KB) that `@modelcontextprotocol/ext-apps` ships at its `app-with-deps` export. The technique comes from the `build-mcp-app` skill in Anthropic's mcp-server-dev plugin.